Time zones keep Sakura, a developer at a bank, from joining most community calls about the Model Context Protocol (MCP) in finance. Her workaround has been asking a colleague abroad to type up what was said, with patchy results.

The MCP Financial Services Interest Group (FSIG) already publishes what she needs. Before each meeting, the agenda, or a link to it, is posted in the GitHub Discussions Meeting Notes category. Afterward, notes are published to that same discussion within 48 hours. MCP meeting governance requires both steps. Sakura can open the Meeting Notes category beforehand to see what is planned and decide whether a late night is worthwhile, then return to that discussion two days after the call to read the notes if she skipped it.